The finance team at a cinema chain has powerful permissions in Claude Enterprise, and the company directory shows fewer people on that team than the developer remembers adding. She wants a script that finds the leftovers and takes them out.

Two Admin API group endpoints do the work. First, page through the group's members with a key holding `read:rbac_groups`, and compare each email with the identity provider's roster:

```
GET /v1/organizations/rbac_groups/{rbac_group_id}/members
```

Then, with `write:rbac_groups`, remove anyone who should no longer be in the group:

```
DELETE /v1/organizations/rbac_groups/{rbac_group_id}/members/{user_id}
```

The script must read every page before comparing, or it will miss names. It should also check the group's origin: for a `scim` group, whose membership the identity provider owns, the removal is made in the identity provider instead of through the API.